**How do I warm the prompt cache before a Message Batches API run on Claude?**

Split the work into two submissions and use the 1-hour cache, the longer-lived alternative to prompt caching's default 5-minute lifetime. This is the most cost-effective sequence:

1. Collect the message requests that begin with the same prefix, for example a shared system prompt or reference document.
2. Submit a batch holding only one request, containing that prefix and a 1-hour cache block. Processing it writes the prefix to the 1-hour cache.
3. Submit the remaining requests as soon as that first batch completes.

Step 3 depends on you: you have to monitor the first job to learn when it finishes. Cache hits in batches remain best-effort, since batch requests can be processed concurrently and in any order.